A `Map` field in a tool class, or `minimum` in the schema derived from that class, is rejected locally by the Anthropic Java SDK under its default settings. The rejection takes the form of an `IllegalArgumentException`, thrown while the request parameters are being built. It comes from the JSON schema check that the beta `MessageCreateParams` builder performs inside `addTool()` when given a tool class.

```java
import com.anthropic.models.beta.messages.MessageCreateParams;
import java.util.Map;

static class TagItem {
    public Map<String, String> tags;
}

try {
    MessageCreateParams.builder().addTool(TagItem.class);
} catch (IllegalArgumentException e) {
    IO.println(e.getMessage());
}
```